Right after a fresh install, a developer at a restaurant reservations startup tries to give an agent the booking system's tools. She goes straight to saving the agent, and the save is rejected.

The steps are out of order. A self-hosted Claude Managed Agents server connects only to Model Context Protocol (MCP) hosts on its allowlist, and that list is empty to begin with. An MCP server is what supplies the agent with tools for another system, so its host must be allowed before the agent is saved.

The working sequence is:

1. Add the MCP server's exact hostname to `mcp.allowed_hostnames` in the settings file.
2. Apply the change.
3. Add the MCP server's URL to the agent with the MCP connector, and save the agent.

For the booking system, steps 1 and 2 were the missing ones.